The developers on Declan's mobile games team have stopped reading security alerts. Their previous tool raised so many alarms that turned out to be nothing that people now archive the messages unopened, and Declan worries a real problem will be archived along with them.

He is evaluating Claude Security, a capability built into Claude that is in beta for users on Enterprise plans. Its validation step speaks to his complaint. Every finding, the record of a suspected vulnerability, goes through multi-stage verification. During that process Claude critically reviews its own findings before they are surfaced to the team. The result is fewer false positives, which are reports of issues that are not real, and less noise for Declan's developers to sort through.